A craft-brewing app has a standard tier and a premium tier, and its developer is upgrading them to Claude Sonnet 5.6 and Claude Opus 5.6. She has already listed everything that changes on Opus and asks whether that list can be copied for Sonnet.

It can, apart from one line. Claude Sonnet 5.6 shares the changes of Claude Opus 5.6, such as the `schema_enforcement_failed` stop and the history-editing check enforced for every account. The exception is data retention. Claude Opus 5.6 requires 30-day data retention, unless Anthropic has authorized the organization to use the model with zero data retention. Claude Sonnet 5.6 doesn't require data retention.

She keeps the retention item on the premium list and deletes it from the standard one. The Sonnet list also needs its own entries: `between_tools` thinking returns a 400, and default effort falls from `high` to `medium`.